**Where programmatic tool calling removes tokens**

Programmatic tool calling (Claude API, code execution `code_execution_20260120` or later) has Claude invoke tools from a script and lowers token consumption in three places. Context receives only the final code output, never the individual tool results. Intermediate steps such as filtering, aggregation and other transformations run as code and consume no model tokens. Finally, several tool calls inside one code execution carry less overhead than the same calls spread across separate model turns.